Zoom OAuth access tokens last 1 hour, according to the OAuth flows guide of the Zoom plugin for Claude in Anthropic's knowledge-work-plugins repository. The figure is the same in all four flows that the guide compares: Server-to-Server (S2S) OAuth, User OAuth, Device Flow and the Chatbot flow. Choosing a different flow does not change how long the access token remains valid.